A technology reporter is assembling a timeline of how insurers adopted language models. For one entry she needs three details about AIG: who the company worked with, which model it started on, and what the resulting tool was meant to do.

Anthropic's case study "Reinventing commercial underwriting" supplies all three. AIG collaborated with Anthropic to build workflows in a highly regulated industry. The work began with the Claude 2.0 model, and the tool that AIG created is called Underwriting by AIG Assist. Its intent was to process and analyze data from every submission received in the lines of business where it is deployed. The reporter should keep that condition in her wording, since the goal covers the business lines that use the tool. She should also describe Claude 2.0 as the starting point, because that is the role the case study gives it.